**Q: My webhook handler in Java pulls the resource ID out of `data.id` for every event. A colleague says that's the old way now. Is she right?**

She is. Version 3.22.0 of the Anthropic Java SDK, released on 2026-12-14, added named resource IDs to webhook event data and deprecated `data.id`. A named resource ID says which kind of resource it identifies; `session_id` is one example.

On 3.22.0 or later, change your handler to read the named field, such as `session_id`, in place of the generic `data.id`. The same release made a similar move for delete responses, adding fields like `skill_id` and deprecating their `id`.